`SKILL.md` is the one required file in every skill directory, according to the skill-development skill in Anthropic's plugin-dev toolkit for Claude Code plugins. The file must contain YAML frontmatter with two required fields, `name` and `description`, along with Markdown instructions, which are also required. Beyond `SKILL.md`, a skill may carry optional bundled resources in three subdirectories: `scripts/` for executable code, `references/` for documentation loaded into context as needed, and `assets/` for files used in output.